**Code review: a SessionEnd statistics hook**

A teammate proposes this Claude Code configuration. `SessionEnd` hooks run when a session ends, and the matcher filters on the `reason` for the exit.

```json
{
  "hooks": {
    "SessionEnd": [
      {
        "matcher": "logout",
        "hooks": [{ "type": "command", "command": "./save-stats.sh" }]
      },
      {
        "matcher": "bypass_permissions_disabled",
        "hooks": [{ "type": "command", "command": "./save-stats.sh" }]
      }
    ]
  }
}
```

The pull request says that `save-stats.sh` takes about three seconds, prints `{"systemMessage": "Stats saved"}`, and is meant for sessions launched like this:

```bash
CLAUDE_CODE_SESSIONEND_HOOKS_TIMEOUT_MS=5000 claude
```

**Comment 1: remove the second entry.** The reason `bypass_permissions_disabled` was removed in Claude Code v2.1.234. Claude Code doesn't send it, so the matcher should be dropped.

**Comment 2: the message will never be shown.** Logging statistics is a good use of this event, but `SessionEnd` has no decision control, and Claude Code discards JSON output fields such as `systemMessage`. The hook also can't hold the session open by blocking termination if the save fails. Record the result in a log file.

**Comment 3: the launch line works on current versions.** The variable is in milliseconds, so `5000` sets the overall `SessionEnd` time budget to 5 seconds. That value also becomes the timeout for every hook lacking its own `timeout`, which covers this script.

**Comment 4: older installs behave differently.** Before v2.1.268, the variable raised only the overall budget. A hook with no `timeout` of its own was still canceled after 1.5 seconds, too early for a three-second script. If anyone on the team runs an earlier version, the variable alone is not enough, so set `timeout` in the hook's own configuration.